**Reviewing a teammate's pull request. They wrote `client.user_profiles.create(name="Example Corp", reference_id="cust-123")`. Is that shape right?**

Not quite: `reference_id` is one level too high. When the Python SDK creates a user profile (the Claude API's record of one end customer), `reference_id` belongs inside the `external_user_details` object. The arguments `name` and `access_type` are the ones that sit at the top level. The corrected call looks like this:

```python
profile = client.user_profiles.create(
    name="Example Corp",
    access_type="passthrough",
    external_user_details={"reference_id": "cust-123"},
)
```

While reviewing, check `access_type` as well. Set `"passthrough"` only for a customer that buys API access from you, and leave the argument out for a customer that uses your product, which gives the default of `application`.